**Pairing session: two Bedrock entries and one missing feature**

Mara, new to the team, was reading the availability details for citations, the Claude Platform feature that attaches supporting passages from supplied documents to Claude's claims.

**Mara:** Bedrock shows up twice. Is that a duplicate?

**Theo:** No. Amazon Bedrock and Amazon Bedrock (bedrock-runtime) are separate platform entries. Each supports citations through the Messages API, and each covers all models.

**Mara:** So is one of them better supported?

**Theo:** The listed support is identical, and that goes for all seven platforms. Besides the two Bedrock entries, you have the Claude API, Claude Platform on AWS, Claude Models on Google Cloud in an Anthropic-managed form and in a Google-managed form, and Microsoft Foundry. One row describes them all: Messages API, Available, all models.

**Mara:** I assumed we would need a large model for this. Our prototype calls `claude-haiku-5-5`.

**Theo:** It can stay. Citations work on every Claude model, so `claude-haiku-5-5` qualifies just as `claude-opus-5-6` does. You turn the feature on in the document block by adding `"citations": {"enabled": True}` in Python, and the model string has nothing to do with it.

**Mara:** Then citations work everywhere?

**Theo:** There is one gap that matters to our planning. Claude Managed Agents does not offer citations. If the museum-guide feature has to show visitors which catalog passage backs a statement, we write that feature as a Messages API call.

**Mara:** I'll update the ticket: either Bedrock entry lists citations, the current model is fine, and the cited answers come from the Messages API.